**I'd like to write my first action for the email agent in claude-agent-sdk-demos. What does the file need to export?**

It exports a `config` and a `handler`. In the UI State and Components Specification for the email agent in `anthropics/claude-agent-sdk-demos`, the example action lives at `agent/custom_scripts/actions/add-expense.ts`. Its `config` is an `ActionTemplate` with `id`, `name`, `description`, `icon` and `parameterSchema`, an object schema listing `properties` and the `required` names. The `handler` is an async TypeScript function that takes the params and an `ActionContext` and resolves to an `ActionResult`. This version is trimmed to one parameter:

```typescript
import { ActionTemplate, ActionContext, ActionResult } from '../types';

export const config: ActionTemplate = {
  id: "add_expense",
  name: "Add Expense",
  description: "Add an expense to the financial dashboard",
  icon: "💰",
  parameterSchema: {
    type: "object",
    properties: {
      amount: { type: "number", description: "Amount in dollars" }
    },
    required: ["amount"]
  }
};

export async function handler(
  params: { amount: number },
  context: ActionContext
): Promise<ActionResult> {
  return { success: true, message: `Added $${params.amount} expense` };
}
```